# How to pick up a long session in Claude Code on the web

These steps rely on improvements that Claude Code 2.1.336 (December 3, 2026) made to Claude Code on the web, mostly for cloud and Remote Control sessions.

1. **Give missing messages time to load.** A session can display "Some messages may be missing". The release changed the page to keep trying to load those messages by itself. It did so usually rather than always.

2. **Look for published artifacts at the top of Outputs.** Outputs lists the files and published artifacts of a session. Version 2.1.336 placed published artifacts above files.

3. **Press Show earlier files for older work.** The release added this button to Outputs. In a long cloud or Remote Control session, it looks for older files.

4. **Pick the repository for a scheduled task's GitHub trigger from one menu.** When you edit the trigger, check the top of the repository menu, where 2.1.336 put the task's own repositories. That ordering replaced a second menu that could appear below the first.

One improvement outside the web interface is relevant to step 1 and step 3 when the session uses Remote Control. The same release improved Claude Code's memory use in sessions with Remote Control on. It did the same for sessions with many MCP servers, resumed terminal sessions, compacted conversations, `/usage`, and longer `claude -p` and Agent SDK sessions.